Members of a birdwatching community submit JPEG, PNG and WebP sightings along with PDF checklists, often with missing or wrong file extensions. The backend holds a fragile helper that guesses each file's MIME type before sending it to Anthropic, because uploads used to demand one.

That requirement belongs to the beta version of the Files API, the Claude API's storage for files that Messages requests reference by `file_id`. When `POST /v1/files` carries `anthropic-beta: files-api-2025-04-14`, the uploaded file part must include a `Content-Type`. Without the header, `Content-Type` on that part is optional, and the API detects the type when it is omitted. The developer can remove the header and then retire the guessing helper. The order matters: while the beta header is still being sent, the helper has to stay, since the type remains required.